Because an owner approves a payroll run sheet one person at a time, a visual artifact (a rendered HTML page) is the format chosen when the owner's preference reads "Best for skill". It is also the default format, and a markdown file is never the fallback. To find out what the owner wants, Claude looks up `Output preference` inside the `## Business context` block. That delivery logic is part of the payroll-prep skill in Anthropic's small-business plugin.